Recruiting software at a construction firm stores a new hire as `jane+hiring@example.com`, while her Claude Enterprise (claude.ai) account uses `jane@example.com`. The developer's sync script downloads every member and compares strings, so it reports her as missing.

The Claude Admin API can do the matching itself. Its member list, `GET /v1/organizations/users`, accepts an `email` filter for finding a specific person. Letter case is ignored, and common variants of one address are tolerated, so `jane+hiring@example.com` matches `jane@example.com`.

In the Python SDK:

```python
client = anthropic.Anthropic()

users = client.organization.users.list(email="jane@example.com")

for user in users:
    print(f"{user.id}: {user.email} ({user.role})")
```

The result is still a list to iterate over. The Enterprise Admin API key making the call needs the `read:members` scope.